Multiple `ImageBlockParam` entries can share one user message in the Claude API C# SDK, and their source types need not match. The request below to `claude-opus-5-6` sends a base64 PNG and a URL image, followed by a `TextBlockParam` that asks about both. Here `imageData` is the base64 string of the PNG and `client` is an `AnthropicClient`.

```csharp
var response = await client.Messages.Create(new MessageCreateParams
{
    Model = "claude-opus-5-6",
    MaxTokens = 1024,
    Messages =
    [
        new UserMessageParam
        {
            Content = new List<ContentBlockParam>
            {
                new ImageBlockParam { Source = new Base64ImageSource { Data = imageData, MediaType = MediaType.ImagePng } },
                new ImageBlockParam { Source = new UrlImageSource { Url = "https://example.com/chart.jpg" } },
                new TextBlockParam { Text = "What is in these images?" },
            },
        },
    ],
});
```